The "File downloads from connectors" setting does not stop Claude from saving a copy of a Microsoft 365 file through the Microsoft 365 connector; Claude can save one even when the setting is off. Cowork in the cloud is off by default on Enterprise plans, yet with it off Claude can still save a copy in another cloud environment or on the computer where Claude is running. Saving copies from work or school accounts is rolling out gradually and isn't available to every organization.